For a shopping or merchant agent to work in the user's local time, the session context needs either the user's IANA `timezone` or an aware `now`, meaning a datetime that carries its zone. The instruction comes from `/scaffold-commerce-agent` in the commerce-builder Claude Code plugin. It is needed because the example host shipped in `anthropics/commerce-agents` reads the server's clock with `datetime.now()`.